An inventory system for a chain of hardware stores uses Java to have Claude write product descriptions. After an upgrade, creating the client throws an exception listing two settings. The code supplies a key and a token together.

The Anthropic Java SDK v3, for API version `2026-10-21`, accepts one credential per builder: `apiKey`, `authToken` or `configurationProvider`. The rule covers the `AnthropicOkHttpClient`, `AnthropicOkHttpClientAsync` and `AnthropicBackend` builders. With two set on one builder, `build()` throws an `IllegalStateException` that names them, whereas v2 sent both the key and the token.

```java
// v2 sent both; v3 throws
AnthropicClient client = AnthropicOkHttpClient.builder()
    .apiKey(apiKey)
    .authToken(authToken)
    .build();

// v3
AnthropicClient client = AnthropicOkHttpClient.builder()
    .apiKey(apiKey)
    .build();
```

A `null` value or an empty `Optional` is not counted. Code that forwards an absent optional token alongside a real key has therefore set only one credential.